The Bundle that an on-call setup attaches in Claude Tag is one that the Claude Tag API can't change. It belongs to a set of Bundles that can be modified only in claude.ai. A Claude Tag Bundle holds domain entries, the rules that allow or block Claude's network requests to named hosts. The Claude Tag API itself is in beta and is available to Claude Enterprise organizations only.